**Is it safe to repeat a service account removal?**

*My cleanup script sometimes runs twice. If it tries to remove a service account from a workspace it already left, do I need to catch a 404?*

No, a repeated removal doesn't fail. The Claude API's Delete Service Account Workspace Member endpoint (`DELETE /v1/organizations/workspaces/{workspace_id}/service_accounts/{service_account_id}`) is idempotent, meaning that repeating the call has the same result as making it once. It returns 200 even when the membership was already removed.

Your script should still allow for two exceptions. An archived workspace returns 400. A DELETE against a service account's implicit default-workspace membership also returns 200, but it changes nothing and that membership stays.